**Picking up a long Claude response where it left off**

Imagine Claude writing an extensive migration guide through the Messages API, and the response stops before the end. The application can have the output continue from that stopping point by using a resumption token. The Messages API feature built around this token, intended for long responses, is named Resumable Messages.